**Tool use system prompt: first line and sequence**

The tool use system prompt is assembled by the Claude API, not by the developer, whenever a request includes the `tools` parameter. Its first sentence is fixed:

```text
In this environment you have access to a set of tools you can use to answer the user's question.
```

Formatting instructions come next. After them are the tool definitions in JSON Schema, then any system prompt that the user specified, and last the tool configuration. The purpose is to instruct the model to use the specified tools and to supply the context they need to operate properly.